**Q: Where does the contact information in the Common Room plugin come from, and on what basis is it processed?**

The Common Room plugin's README describes two origins. One is the set of tools your workspace connects to Common Room: CRM, product, community and website. Common Room processes that data on your company's behalf, under its agreement with your company.

The other is Common Room's enrichment and Prospector data. For this, the stated basis is Common Room's legitimate interests in providing business contact data, whether it comes from licensed vendor datasets or publicly available sources. The README adds that Common Room aggregates data from multiple third-party vendors, which provide commercially licensed datasets of professional contact information, and points to Common Room's Privacy Notice at https://www.commonroom.io/privacy-policy/.